Midway through a Claude Code session on her travel-booking plugin, Mei asks Claude to set up tests by running the setup command for her. She expects a blank file to appear, but the command's output is a set of instructions.

That is how `claude plugin eval init` behaves in this setting. The command creates an eval suite, the test cases for a plugin, usually through an authoring interview about what the plugin should do well. When Claude runs it from inside a Claude Code session, it prints the interview instructions for that session to follow rather than writing a template.

```bash
claude plugin eval init
```

Mei needs Claude Code v2.1.269 or later, and the command should run from the plugin's root folder.